**Curated integration marketplace**

A curated integration marketplace is an internal "app store" of pre-approved MCP servers, recommended in Anthropic's guide "Scaling agentic coding across your organization". MCP servers use the Model Context Protocol to add context and functionality to Claude Code. For each tool, the marketplace includes security assessments, approved use cases and implementation guidelines. According to the guide, this prevents shadow IT adoption while enabling innovation.